Background commands in Claude Code got two improvements in version 2.1.349, released December 16, 2026. In cloud, `-p` and Agent SDK sessions, when a background command reached its two-hour limit, Claude became able to keep waiting for a long job or to resume it. Separately, when a background command was stopped because memory ran low, Claude became able to restart it to keep waiting for something or to resume a job.